**Pasting a server's settings into a bug report**

Rahul is filing a bug about an MCP (Model Context Protocol) server that is currently down, and the maintainer asked how he has it configured.

The MCP Inspector CLI reads its catalog, the file of saved server entries, without connecting to anything. The `servers/list` method lists the entries, and `servers/show` displays one:

```bash
mcp-inspector --cli --catalog ~/.mcp-inspector/mcp.json --method servers/list
mcp-inspector --cli --catalog ~/.mcp-inspector/mcp.json --method servers/show --server my-server
```

Rahul must read the output before posting it. `servers/show` redacts secret-bearing fields: `env` values, sensitive headers and OAuth client secrets. It does not scrub credentials embedded in a server `url` (userinfo or query tokens) or in stdio `args`. Raw URL and `detail` fields should be treated as sensitive before they go into an issue.